An External Storage's `provider_config` describes the Google Cloud bucket registered for Enterprise Frontier Safeguards (beta) customer-owned storage, through the fields `type`, `project_number`, `bucket_name` and `region`. The External Storage is Anthropic's record of that bucket. To change one of those fields while no workspace uses the bucket yet, delete the External Storage and then register the bucket a second time through the Admin API with the corrected value.